The `name` field is one of two required fields in the YAML frontmatter of an Agent Skill's `SKILL.md`. It follows four rules:

- It is at most 64 characters long.
- It contains only lowercase letters, numbers and hyphens.
- It cannot contain XML tags.
- It cannot contain the reserved words `anthropic` or `claude`.

A value that meets all four:

```yaml
name: managing-databases
```

A value such as `claude-tools` breaks the reserved-word rule.